A freelance writer has been commissioned to produce a history unit, and her editor has asked that it follow Oak's approach to curriculum design. She needs to know what that approach consists of and how to hold her draft to it.

Oak National Academy has six curriculum principles:

1. knowledge and vocabulary rich
2. sequenced and coherent
3. evidence-informed
4. flexible
5. diverse
6. accessible

The Oak National Academy plugin for Claude includes an item named `oak-curriculum-principles`, which applies these six principles. It is described as being for designing, writing or reviewing, so it fits her early planning as well as her later edits. With the plugin added to Claude, she has the list her editor meant and a named item whose purpose is to apply all six principles to the work.